**Our service is fully async. What should I use when I need to customize the HTTP layer under the Anthropic Python SDK?**

Use `DefaultAsyncHttpxClient`. It is the async counterpart of `DefaultHttpxClient`, and both come with the SDK for this purpose. Their advantage over a raw `httpx2.Client` is that the SDK's default timeouts and connection limits are preserved while you change what you need. The synchronous one is supplied like this:

```python
from anthropic import Anthropic, DefaultHttpxClient

client = Anthropic(
    http_client=DefaultHttpxClient(proxy="http://my.test.proxy.example.com"),
)
```

Never pass a client from the `httpx` package. Since version 1.0, `anthropic` is built on `httpx2`, and an `httpx` object such as `httpx.Client` is rejected or fails at request time.